**Q: I assumed a bulk price edit in TRES Finance replaces every price in the date range unless I say otherwise. Is that right?**

No, the default is the more cautious behavior. The `bulkFiatEdit` mutation, used by the tres-cost-basis skill in the TRES Finance plugin for Claude Code, has an optional Boolean called `updateExistingFiat`. With `updateExistingFiat: false`, which is the default, the edit only fills in fiat values that are missing. With `updateExistingFiat: true`, it overwrites all fiat values in the date range. These variables only fill the gaps for one asset in January 2024:

```json
{
  "assetClassId": 42,
  "currency": "USD",
  "startDate": "2024-01-01",
  "endDate": "2024-01-31",
  "unitPrice": 1.0,
  "updateExistingFiat": false
}
```